**Q: Where do I get a listing of the objects in our Enterprise Frontier Safeguards bucket, including what's under `safeguards-data/`?**

Look at the S3 Inventory reports, which Amazon S3 delivers into the same bucket. The setup file for customer-owned storage in Enterprise Frontier Safeguards (EFS, in beta) configures daily reports for `slab/` and `media/`, and those land under `inventory/`.

Two further reports cover the same prefixes under `safeguards-data/`. You'll find them under `safeguards-data/inventory/`.

Delivery is already permitted, because the bucket policy lets Amazon S3 write the inventory reports. A lifecycle rule expires the reports after 14 days.